`client.messages.create` in the Anthropic Python SDK uses adaptive thinking, where Claude determines whether and how long to think, when it receives `thinking={"type": "adaptive"}`. This example calls Claude Opus 5.6 with an output limit of 16000 tokens. The loop checks each block's type, so only text blocks are printed.

```python
client = anthropic.Anthropic()

prompt = (
    "Our nightly job fails on the last day of some months, but "
    "not all. It adds one month to the current date. What is the "
    "likely bug?"
)

response = client.messages.create(
    model="claude-opus-5-6",
    max_tokens=16000,
    thinking={"type": "adaptive"},
    messages=[{"role": "user", "content": prompt}],
)

for block in response.content:
    if block.type == "text":
        print(block.text)
```